The compaction-window warning in Claude Code's `/context` output looks like `Context is 94k tokens past the 200k-token compaction window — run /compact to reduce usage.` It appears when a conversation passes a compaction window, a boundary that can be lower than the model's context window. You have two responses. In a multi-turn conversation, `/compact` summarizes the earlier turns and frees space. If you would rather begin fresh, run `/clear`.